**Does the "Claude Code for Financial Services" webinar show anything running, or is it only talk?**

It shows the tools in action. According to its claude.com page, the on-demand webinar "Claude Code for Financial Services," featuring Boris Cherny, includes live demonstrations of Claude Code and the Agent SDK powering real workflows. The page describes a range. At one end are SWE (software engineering) agents that accelerate development. At the other are compliance and claims agents that automate complex review processes. The demonstrations therefore cover both agents that help with building software and agents that handle review work in financial services.